**Decision guide: limiting an agent's risk, with Curative's answers**

Curative, which sells health insurance to employers, built the provider-contracting agent Gwen, which runs mostly on Claude Opus. The answers below are Curative's, as published on claude.com on November 10, 2026.

**Should early experiments involve protected health information (PHI)?** Curative says to experiment elsewhere first. It kept Gwen away from PHI for a long time so that early errors fell in lower-risk settings, then carried what it learned into what CEO Fred Turner called "PHI land." Agents that handle PHI now are logged for audit, and back-end controls restrict what enters a conversation.

**How much should the agent decide alone at launch?** Give it less than you believe it can manage. At first a human queue approved every Gwen rate above the template. The limits eased in steps and for more deterministic decisions, and a rate reviewer agent came afterward, with Turner approving what it doesn't clear.

**Should the agent remember past deals?** Gwen does not, and each run sees a single provider. The sales agent Brad keeps memories, which works but needs care, since Turner warns that wrong notes can produce "doom loops" around a bad memory that can never be cleared.

**What if the agent acts unprompted?** Observe it and check the fit with your risk profile. Gwen made a flyer with its Python tool at providers' request, with no policy directing it. After an in-network front desk turned a member away, it asked for staff training and confirmed the member got in.

**How should mistakes be judged?** Plan for them and compare with the alternative. CTO Isaac Turner's bar is how many regrettable mistakes a thousand people signing contracts would make.